**Q: I'm nervous about leaving an agent running overnight on Claude Managed Agents. Can I make a single run stop at a fixed amount of money? Bonus if it makes runs cheaper.**

You can have the stop, but not the bonus. A Claude Managed Agents session budget is a hard dollar stop on one session, so it caps the damage if a run spends out of control. Its amount is given in cents: "500" is $5.

A session budget is a backstop and does not reduce cost per task. The budget control that saves money is the task budget, a token budget that Claude sees and paces itself against. That one is advisory rather than a hard stop, is in beta, and is not available on every current model.